**Pointing a self-hosted server at a specific Foundry resource**

For a Microsoft Foundry resource reachable at `my-resource.services.ai.azure.com`, the name that a self-hosted Claude Managed Agents server needs is `my-resource`, the part before `.services.ai.azure.com`. Authentication is handled apart from this name, with the credential drawn from the server's environment. In the settings file, set `inference.provider` to `foundry` and write the name in `inference.foundry.resource`.